**Q: Is a Console Admin API key the only credential the Claude Rate Limits API accepts? I'd prefer to run this job under a service account.**

A service account can work. The Rate Limits API endpoints need Admin API credentials, and these qualify:

- a Console Admin API key
- an access token that has the `org:admin` scope
- a personal or service account key scoped to the organization

With the last option, the key has the permissions of the user or service account it belongs to, so check what that account is allowed to do. Scope matters as well: any key scoped to a single workspace is unusable for these endpoints, and that includes workspace keys.